A 3D-printing shop's agent can quote a job, queue it or cancel it through the shop's own functions. The developer's loop runs whatever the agent requests, and she has started a hardcoded list of function names to hold back.

Claude Managed Agents already attaches a verdict to each request. When the agent calls a custom tool (a function her code executes), the stream delivers an `agent.custom_tool_use` event carrying `id`, `name`, `input` and `evaluated_permission`. A hand-written loop switches on that last field, which is allow, ask or deny. In the TypeScript SDK:

```typescript
if (event.type === "agent.custom_tool_use") {
  switch (event.evaluated_permission) {
    case "allow":
      // run the tool, then send its result
      break;
    case "ask":
      // send a confirmation; run the tool only if approved
      break;
  }
  // deny: do nothing, the server answers the call
}
```

Permission policies on custom tools first appear in `@anthropic-ai/sdk` 1.19.0.